`UPVOTE`, `CLICK`, `VIEW`, `DOWNVOTE` and `DISMISS` are values of the `event` field that the enterprise-search skill, from Anthropic's claude-tag-plugins repository, sends to Glean's `/rest/api/v1/feedback` endpoint. They fall into two groups. `UPVOTE`, `CLICK` and `VIEW` say that a search result was useful: it was read and relied on. `DOWNVOTE` and `DISMISS` say that a result was not useful: it was opened or considered and then rejected.